**Seeing all versions of a Managed Agents agent**

After several prompt updates, a Managed Agents agent has multiple numbered versions stored on the server under one ID. Someone choosing a version to pin sessions to, or to roll back to, may want to see them all. The Anthropic Python SDK returns the complete set when the agent ID is passed to `client.beta.agents.versions.list`.

```python
from anthropic import Anthropic

client = Anthropic()
client.beta.agents.versions.list(AGENT_ID)
```